Three kinds of traffic need three homes when you offer zero data retention (ZDR) on the models your Platform Zero Data Retention terms cover: requests for eligible customers, requests for ineligible customers, and your own use of Claude. What counts as a home depends on the platform. Elsewhere it can be an account, a project, or a subscription, but on the Claude API, on Claude Platform on AWS, and on Claude Models on Google Cloud (Anthropic managed), it is a workspace. One exception applies to your own usage: choose a separate organization if you intend to adopt Enterprise Frontier Safeguards.